A `javascript:` URL passed to `navigate` in the beta browser toolset (Anthropic's Python and TypeScript SDKs) runs script in the current page, even with the `javascript_exec` member off. The `confirm` approval callable sees only a `navigate` call, so one that gates just `javascript_exec` and `file_upload` would approve it. Your driver, the code operating the browser, must refuse `javascript:` URLs. Anthropic's example URL policy, the check applied to `navigate` URLs, refuses them before `confirm` runs.